**Briefing: results that Fountain reports from using Claude**

*Subject.* Fountain, a platform for managing frontline workforces, built its hiring and support tools on Claude. The figures below come from Anthropic's customer case study on Fountain. They differ in scope, so they are grouped by what they describe.

*Workflow figures.* The case study lists three outcomes that Fountain achieved with Claude:

- Manual screening effort fell by 50%.
- Onboarding workflows saw time savings of 30–40%.
- Candidate conversion rates showed a 2x increase with AI-enabled workflows.

*Individual customers.* Two results are tied to particular Fountain customers, neither of them named. A major logistics customer used Fountain's Claude-powered agents to fully staff a new fulfillment center in under 72 hours, a job that previously took over a week. Another customer enabled the AI assistant and afterwards reported a 30% drop in HR support tickets.

*Applicant preference.* Will Jensen, Fountain's Senior Director of Strategic Projects, cited the company's own reporting: "Our reports show that frontline applicants and workers prefer our AI tooling as well, with the majority of applicants opting to speak with our AI Recruiter instead of a human." AI Recruiter is one of the Claude-powered capabilities of Fountain's platform. The case study adds that the AI interface works at any hour and has no time constraints, which lets applicants finish the screening process when it suits them.